**Our runner wrapper has `set -u` and dies with "unbound variable" on some sessions but not others. What's going on?**

Some variables the runner provides aren't set for every session, and under `set -u` Bash stops when it expands an unset one. For a wrapper script in a Claude Code self-hosted environment (public beta on Team and Enterprise plans), expand these six with a default:

- `CCR_SESSION_ACCOUNT_EMAIL`
- `CLAUDE_RUNNER_CLIENT_PLATFORM`
- `CLAUDE_CODE_RUNNER_FORWARDER_ORIGIN`
- `CLAUDE_CODE_REMOTE_SLACK_THREAD_URL`
- `CLAUDE_CODE_REMOTE_SLACK_THREAD_TS`
- `CLAUDE_CODE_REMOTE_SLACK_CHANNEL_ID`

The form is `"${CCR_SESSION_ACCOUNT_EMAIL:-}"`, which expands to an empty string when the variable is missing. The creator email, for example, is unset when the session token carries none, as in sessions your organization's service identity creates.